**One of my skills synced from claude.ai has `!` commands and `@` file references in its body. In Claude Code on my laptop they do nothing. What did I break?**

Nothing; Claude Code blocks those on purpose. Version 2.1.228, released August 11, 2026, hardened skills synced from claude.ai in three ways:

- On your machine, their bodies stopped running `!` commands and expanding `@` files, which is what you noticed.
- They no longer shadowed local commands or MCP prompts, so a synced skill can't take the place of one of those.
- Their descriptions were sanitized and labeled.

The hardening was specific to skills synced from claude.ai, so write those skills without depending on `!` or `@` on your machine.